Axiom builds AI to predict drug toxicity and calls Claude "an invaluable progress multiplier." The company says it has used billions of tokens in Claude Code and uses it to write many of its PRs (pull requests). Axiom adds that, with the right MCP servers, Claude agents can directly query databases and storage services to interpret, transform and test correlations in data. According to Axiom, the agents help it identify which data and features are most useful for predicting clinical drug toxicity.